**`"resources": "dynamic"` in MCP skill entries**

`"resources": "dynamic"` marks an Agent Skill whose content is generated dynamically. In SEP-2640 (MCP Skills Extension, created 2026-04-23, status Final), a skill entry's `resources` field otherwise holds an array of files with digests. A dynamically generated skill carries the string value instead, and it does so through both `skills/list`, which enumerates a server's skills, and `skills/get`, which returns one skill by URI:

```json
"resources": "dynamic"
```